# Decision guide: does copyleft trigger for this dependency?

Knowing a license's name does not settle a review. The `oss-review` skill in the ip-legal plugin of Anthropic's claude-for-legal repository holds that the linking relationship, the way a product consumes a dependency, determines whether copyleft actually triggers. These questions follow its analysis.

1. **Is the dependency statically linked or compiled into the same binary?** The works are combined, which is a strong signal that copyleft triggers.
2. **Is it dynamically linked as a shared library?** The works stay separable at runtime. LGPL explicitly permits this as a "work that uses the Library." For GPL the position is contested: the FSF says the result is derivative, and others disagree.
3. **Are headers or inline functions included?** A derivative work can result, depending on how much is included.
4. **Does it run as a subprocess or over IPC?** Separate processes that communicate over well-defined interfaces are generally not derivative.
5. **Is it reached by a network API call?** Most licenses do not trigger. AGPL does, because under its network-interaction clause serving the software over a network is distribution. An AGPL component behind an API in a microservices architecture still triggers.
6. **Is the license MPL?** Its copyleft is file-scoped, attaching only to modified files and not to the whole work. Check whether any copyleft files were modified.

The answers set the severity rating. The skill rates static-linked LGPL in a proprietary product Critical and dynamic-linked LGPL Low, which gives one license opposite ratings. It warns that "LGPL — weak copyleft, linking rules vary" without the linking analysis is the answer that gets an engineer sued.